Two routes could shorten the wait in a code-review bot built on the Claude API: a few adjustments that leave the bill alone, and one option that costs more. The founder needs to know whether the extra spending is worth it.

Reports from `/claude-api latency-optimize`, the latency workflow of the claude-api skill, are shaped for that decision. Seconds, quality and cost always appear together. Where a result depends on paying more, the report shows beside it what the changes that add no cost achieve on their own. The founder thus sees one line for the no-added-cost changes alone and another for the result that includes the paid option, each with its wait in seconds, its quality and its cost. "Adds no cost" refers to dollars only, so those changes still need the project's eval to show that quality held.